**First credential on the Claude's connectors tab (Claude Tag)**

The first credential that an admin adds for a service, such as GitLab, from the Claude's connectors tab in Claude Tag is on in every workspace and every channel as soon as it is saved. Saving happens when the admin clicks **Connect**. Anyone who wants the GitLab connector to have a narrower reach should work out where it ought to apply before saving it.